**Does `thinking_tokens` go up when Claude Fable 5 writes more notes between tool calls?**

*We chart that number and want to know if narration inflates it.*

It doesn't. Those notes are progress updates (beta), and although Claude Fable 5 returns them as `thinking` blocks, they are excluded from `thinking_tokens`. Your chart of that figure won't reflect them.

The number that does move is `usage.output_tokens`. Each note counts there at its full length. The text shown in an update block is only a summary, normally a sentence or two, so the count is based on the complete note and not on the shorter text you can read. The same accounting holds for every model that supports progress updates.